**The required `anthropic-beta` value for each endpoint-scoped API**

`anthropic-beta` must carry a specific value on every request to certain beta (experimental) endpoints of the Claude API:

- `/v1/memory_stores` and its sub-resources: `agent-memory-2026-07-22`
- `/v1/tunnels`: `mcp-tunnels-2026-06-22`
- `/v1/agents`, `/v1/sessions` and `/v1/environments`: `managed-agents-2026-04-01`

The `client.beta` namespace of the Claude SDK attaches the matching value automatically, so only raw HTTP callers write it themselves. A raw request to `/v1/tunnels` includes this line:

```http
anthropic-beta: mcp-tunnels-2026-06-22
```

One platform differs: memory store endpoints on Claude Managed Agents for Amazon Bedrock take `managed-agents-2026-04-01`.